A small game studio generates dialogue for background characters. Years ago a developer wrote a shared request helper that attaches the same sampling settings to every call: `temperature`, `top_p` and `top_k`. Now the studio is pointing that helper at Claude Haiku 5.5 and wonders which values to carry over.

None of them should be carried over. Requests to Claude Haiku 5.5 (`claude-haiku-5-5`) should omit `temperature`, `top_p` and `top_k`. Omitting means leaving the three fields out of the request, so the fix is to stop the helper from adding them when this model is the target.

For other code changes, the studio can follow the Claude Haiku 5.5 migration guide. To shape how the characters sound, it can use the guide Prompting Claude Haiku 5.5, which covers behavioral differences and prompting patterns specific to this model.